**Q: Can I skip the sandboxing and let Claude's computer use drive my own laptop? It seems quicker.**

Don't skip it. Computer use, which lets Claude take screenshots, click, type and move between applications on a desktop, should always run in an isolated environment. The reason is security: isolation lets Claude interact with applications and websites without putting your personal data or system security at risk.

The typical way to get that isolation is a Docker container running a desktop environment, with a browser instance that Claude can control and a chat interface where you give instructions. The whole arrangement stays completely separate from your main system, so Claude works in the isolated desktop instead of on your own.